**Q: Checking my reading of Claude's browser and computer toolsets: one entry each, no name field, and anything I turn off vanishes from what the model sees?**

That reading is correct. In the Claude Messages API, `BrowserToolset20260801` and `ComputerToolset20260801` are each a single entry in the request's `tools[]` array, and neither carries a `name`. Each entry declares a tool family: the browser family for the first and the computer family for the second. The individual tools within a family are called members, and they can be disabled through the entry's `configs` field. The model is served the family's tool with any members disabled via `configs` removed from its schema. A custom `Tool`, by contrast, is called by its `name`.